When Claude.ai refuses a user access to a file, the denial shows up in the Compliance API's activity list (`GET /v1/compliance/activities`). The record points to the refused file with an ID like "claude_file_01HX..." in `claude_file_id`. If the attempt came through an artifact, `claude_artifact_id` (for example "claude_artifact_01HX...") names it, and if it came through a project, `claude_project_id` (for example "claude_proj_01HX...") does the same. To list only these denials, filter on the type `claude_file_access_failed`:

```
GET /v1/compliance/activities?activity_types[]=claude_file_access_failed
```